`future.result()` supplies the `content` of a slow call's final `tool_result` when the background work ended without raising. Anthropic's Python loop for async tools on the Claude Messages API sends that block with no `status` field. It first checks `future.exception()` on the finished future, and an exception produces a `"failed"` result that names the work, the error type and the message.

```python
error = future.exception()
if error is None:
    results.append({"type": "tool_result", "tool_use_id": tool_use_id, "content": future.result()})
else:
    results.append({"type": "tool_result", "tool_use_id": tool_use_id, "content": f"{package}: {type(error).__name__}: {error}", "status": "failed"})
```